A quality engineer has written up defects on parts from a closed work order, yet the MES (the shop-floor execution system) shows no output for it. The data-consolidate skill in Anthropic's Claude for Manufacturing plugin classes such a work order as Class 6, a genuine one-sided record, which usually means nothing is wrong. But a work order cited on an NCR (nonconformance report), on inspection rows or by a lot was plainly run, so the skill checks for that evidence first. Where it exists, the record keeps class 6 and carries `contradicted_by`, naming the source and record, as in `quality_ncrs.csv NCR-2026-0141`. Consumers route it as an exception, "one-sided, contradicted by NCR-2026-0141", never to "Checked, nothing wrong". Only evidence of the missing activity itself contradicts: downtime or maintenance on a machine with no production does not.